**Q: I'm about to give a freelancer outside our organization Editor access to a Claude artifact. What can't they do? I'd hate for them to delete it.**

They can't delete it. An outside Editor invited by email (in beta) can make changes and can invite other people, and the artifact's owner is notified when they do. Their uploads are limited to images and videos.

Expect some features to be unavailable to them: any part of the artifact that relies on Claude or on your connectors won't work for the freelancer. Docs are the exception. Someone you invite to a doc can ask their own Claude to work on it.